On Omar's hourly spending graph, the last few hours always sag toward zero and then fill in later. He currently drops the final bars by guesswork. The legacy Claude Enterprise cost report, `GET /v1/organizations/analytics/cost_report` (Claude Enterprise plan, `read:analytics` scope), tells him where complete data ends through `data_refreshed_at`, the RFC 3339 timestamp of the newest data refresh that the request reads. Time buckets beyond it are incomplete, so for stable results he sets `ending_at` to that value or earlier.

The timestamp is determined when the first page is served, and later pages repeat it unless the first page returned null. A null means that no export yet covers any part of the requested range, and every bucket's `results` list is then empty. For new integrations, `GET /v1/organizations/analytics/cost` is the endpoint to choose.